An engineering lead is deciding whether to rewrite her team's checkout flow. The code is in one place, the design document in another, last quarter's decisions in a third, and the usage numbers in Mixpanel. She wants all of these weighed together instead of one at a time.

The Mixpanel connector's listing in the Claude marketplace addresses this case. It says: "With Mixpanel as persistent context, Claude can reason about your product data alongside your code, documents, and decisions, across any conversation." By the listing's account, then, her product data is not limited to one chat, and Claude can consider it next to the other material she brings. To use it, she selects "Add to Claude" on the Mixpanel listing on claude.com, which lets her query and analyze her Mixpanel data directly in Claude.